**`CLAUDE_RUNNER_SPAWN_REASON` on self-hosted runners**

`CLAUDE_RUNNER_SPAWN_REASON` is a variable in the environment of the spawn-runner hook, which belongs to the orchestrator of the Claude Code self-hosted runner. Claude Code 2.1.318 added it on November 4, 2026. Its value says why Anthropic sent the request, with `runner_lost` and `resumed` as two examples. When Anthropic sent no reason, the variable is unset.